**`mcpToolTimeoutSec` in Code sessions**

`mcpToolTimeoutSec` is the Claude Desktop on 3P (third-party) configuration key for the per-call timeout on MCP (Model Context Protocol) tools. It applies to Code sessions as well, since the app passes it directly to the Claude Code process that runs them. If a user has set `MCP_TOOL_TIMEOUT` on their own, the value in `mcpToolTimeoutSec` takes precedence over it.